**Once a `user.tool_confirmation` shows up on my Managed Agents stream, the approval is final and I can run the tool. Correct?**

Only if the event has `processed_at`. Without that field, the confirmation is merely queued, and the server can still drop it. The TypeScript reference loop for Claude Managed Agents (beta) ignores queued confirmations and treats the first processed one for a `tool_use_id` as the decision:

```typescript
if (!("id" in event) || seen.has(event.id)) return;
if (event.processed_at) {
  seen.add(event.id);
} else if (event.type === "user.tool_confirmation") {
  return;
}
// later, for user.tool_confirmation:
if (!states.has(event.tool_use_id)) states.set(event.tool_use_id, event.result);
```

`seen` is a set of event IDs used for deduplication, and `states` maps call IDs to their state. An ID enters `seen` only once its event has `processed_at`, so the processed copy is still handled when it arrives.